Zain Lakhani, Chief AI Officer at the product analytics company Pendo, named the experience that convinced Pendo "this was real": he and the company's CEO, working as a pair, shipped production software for Novus with the Agent SDK. Novus is Pendo's product that detects and fixes usability issues in customer applications. From that experience Lakhani drew a conclusion: "If two people, one of whom is also running a company, can build and launch a product, the barrier to entry is much lower than people think."